**Finding out why a record will not save**

A loan officer reports to Adaeze, the nCino administrator at her credit union, that a record refuses to save. Adaeze suspects a rule, an automation or a setting, and she wants to look at the candidates before touching anything.

Claude can look with her through the nCino MCP, a connector from the Claude marketplace that links Claude to an nCino environment. It lets Claude inspect configuration such as:

- Apex classes
- flows
- FlexiPages
- validation rules
- feature flags
- system properties

Adaeze might begin by asking Claude to inspect the validation rules, then move to flows and Apex classes if the rules explain nothing. Feature flags and system properties are open to inspection in the same conversation. The connector is intended for this kind of troubleshooting, where an administrator asks questions instead of clicking through the console.